Fetching the first page of a Claude Enterprise organization's Plugins from a shell takes a URL and two headers. One header sets the API version to `2026-10-21`, and the other supplies the key from the `ANTHROPIC_API_KEY` environment variable as a bearer token.

```bash
curl https://api.anthropic.com/v1/organizations/plugins -H 'anthropic-version: 2026-10-21' -H "Authorization: Bearer $ANTHROPIC_API_KEY"
```

This command calls the Claude API's List Plugins endpoint, which is closed to Claude Platform (Claude Console) organizations and to organizations with HIPAA readiness enabled.